An API key isn't enough to operate a local Claude Code session from claude.ai/code or the Claude mobile app. The feature that does this, Remote Control, needs the machine running the session to be signed in with your claude.ai account. If you want that session to begin with file edits auto-approved, choose the permission mode at launch by running `claude remote-control --permission-mode acceptEdits`.